# Three stopping points on the way to clearing an attestation

Clearing an attestation, the value saved on a control on the Security posture page in claude.ai, takes only a few clicks and irreversibly deletes its comment. Each stage gives you a chance to stop.

**Stop 1: the refusal message.** Neither comment-related refusal starts with clearing. If the page says it no longer shows a comment for your organization, get in touch with your Anthropic account team. If it says a comment couldn't be loaded, reload and try again.

**Stop 2: the control's details.** Every member who can attest is able to clear. **Clear attestation** is in the actions menu that ends the attestation's line. Some attestations show a trash-icon button instead, such as one that has ended on an automatic control or an information-only control.

**Stop 3: the confirmation.** What it says varies, so read it knowing which case you are in:

- *Your organization cannot see the comment.* The text does not mention the comment, yet confirming deletes it.
- *A comment could not be loaded.* The text adds "Clearing also deletes any comment that couldn't be loaded." For an accepted risk on an automatic control or an information-only control, it says "reason."
- *The exception.* An Accepted risk or Failed attestation on an automatic control can carry a note that it is not in effect because the control's check passes. Regardless of the message you got, this confirmation warns that any saved comment will be deleted and that clearing cannot be undone, without the "couldn't be loaded" sentence.

Once you confirm, the Activity Feed records the clear. Someone reading that activity later cannot tell from it that a comment was deleted.